A graduate student setting up a notebook for a Claude project with many tools runs a plain pip install and hits a build problem involving pythran. He also finds the long installation output distracting.

The Claude Cookbook recipe "Tool search with embeddings", a Python guide to semantic tool search, installs its dependencies in a way that addresses both complaints:

```python
%pip install --only-binary :all: -q anthropic sentence-transformers numpy python-dotenv
```

The `--only-binary` option is there to avoid build issues with pythran, and `-q` avoids printing too much to stdout. The command installs four packages: `anthropic`, `sentence-transformers`, `numpy` and `python-dotenv`. After it finishes, he may need to restart the notebook kernel to use the updated packages. He can then load his environment variables and create the Claude client.